"Why did my terminal turn into a browser?" asks a new hire working on a garden-planning chatbot. He typed a command to list a session's events, expecting text that he could scroll back through and copy, and an interactive view opened instead.

That view is the default. When an `ant` CLI list command runs in a terminal, it opens an interactive explorer. Adding `--format auto` overrides the explorer. For the events of a Claude Managed Agents session, the command becomes:

```bash
ant beta:sessions:events list \
  --session-id session_01JZCh78XvmxJjiXVy3oSi7K \
  --type agent.message \
  --transform 'content.0.text' \
  --raw-output \
  --format auto
```

Here `--type` selects the agent's messages, `--transform` picks the text of each message's first block, and `--raw-output` removes the quotes, so the replies are printed as plain text.